**An expiring CA on a tunnel that has to stay up**

When the certificate authority (CA) behind an MCP tunnel nears the end of its validity, the replacement can be active alongside it. On Claude Platform, where MCP tunnels are in research preview, a tunnel holds as many as two active CA certificates simultaneously, so rotation needs no downtime. The new certificate is uploaded through the Tunnels REST API with `POST /v1/tunnels/{tunnel_id}/certificates`.